The trip summaries produced by a birdwatching app keep quoting one content-farm site that gets species names wrong. The developer's stopgap is a line in the system prompt begging the agent to avoid that site, plus a script that scans the output for its address.

A configuration option does this more directly. In Claude Managed Agents, which is in beta, the built-in web search and fetch tools search the web and retrieve content from URLs, and they can be restricted by domain. A blocklist names the domains to keep out, which suits a case with one or two bad sites. An allowlist names the domains that are permitted, which would suit an app that trusts only a few ornithology references. The restriction is optional, so the tools can also be used with neither list.